**When is stdout logging safe for an MCP server?**

Log lines sent to standard output are harmless only when they can't get mixed into the server's protocol messages. Among Model Context Protocol (MCP) servers, the HTTP-based kind meets that condition, as its HTTP responses are unaffected by whatever goes to stdout. The permission doesn't carry over to servers that run over STDIO. For those, stdout is off limits, since writing to it corrupts the JSON-RPC messages and the server breaks.